Application Default Credentials are among the Google Cloud credentials accepted by both Claude Models on Google Cloud (Anthropic managed) and Claude Models on Google Cloud (Google managed). Sharing a credential type does not mean sharing access, however. Each offering has its own IAM roles, and you grant access to each one separately through those roles.